**When a project's approval gate stops running**

An approval gate written as a hook in `.claude/settings.json` will be blocked once an organization restricts Claude Code to managed hooks. Under that restriction, nothing from user, project or local settings runs; the survivors are managed hooks, Agent SDK hooks and the hooks of plugins force-enabled by managed settings. Anthropic's "The AI-native SDLC playbook" gives the remedy: define the gate in the `hooks` block of the managed settings file itself. The key responsible for this behavior is `"allowManagedHooksOnly": true`.